**Who decides what an agent does with an incoming MCP event**

Starting a new agent turn, adding the event to the conversation context, and placing it in a queue for processing are all possible reactions to an upstream event. The choice belongs to the application and its agent framework. The client SDK's part is to surface the event to the agent runtime, regardless of delivery mode. No rule on this point exists in the Model Context Protocol Events extension, defined in SEP-3415 (created 2026-10-05).